### Starting from zero tools and opting in

**Asked:** My agent only searches a codebase and reports back. Can Claude Managed Agents begin with every built-in tool off so that I name just the few it needs?

**Answered:** Yes. On the `agent_toolset_20260401` entry, which is the built-in toolset of Claude Managed Agents (beta), set `default_config.enabled` to `false`. That turns the baseline off for the whole set. Then add one `configs` entry with `"enabled": true` per tool you want. For a search-and-read agent:

```json
{
  "type": "agent_toolset_20260401",
  "default_config": { "enabled": false },
  "configs": [
    { "name": "read", "enabled": true },
    { "name": "glob", "enabled": true },
    { "name": "grep", "enabled": true }
  ]
}
```

The same shape works for any other selection, for example `bash`, `read` and `write`. Tools you leave out of `configs` stay disabled.